**Where does `strict` go in `messages.create`? I tried to find a top-level argument for my travel agent and came up empty.**

It belongs on each tool definition, next to `name` and `input_schema`. This Claude API call with the Python SDK and `claude-opus-5-6` uses two strict tools:

```python
client = anthropic.Anthropic()
response = client.messages.create(
    model="claude-opus-5-6",
    max_tokens=1024,
    messages=[{"role": "user", "content": "Help me plan a trip from New York to Paris for 2 people, departing June 1, 2026"}],
    tools=[
        {
            "name": "search_flights",
            "strict": True,
            "input_schema": {
                "type": "object",
                "properties": {
                    "origin": {"type": "string"},
                    "destination": {"type": "string"},
                    "departure_date": {"type": "string", "format": "date"},
                    "travelers": {"type": "integer", "enum": [1, 2, 3, 4, 5, 6]},
                },
                "required": ["origin", "destination", "departure_date"],
                "additionalProperties": False,
            },
        },
        {
            "name": "search_hotels",
            "strict": True,
            "input_schema": {
                "type": "object",
                "properties": {
                    "city": {"type": "string"},
                    "check_in": {"type": "string", "format": "date"},
                    "guests": {"type": "integer", "enum": [1, 2, 3, 4]},
                },
                "required": ["city", "check_in"],
                "additionalProperties": False,
            },
        },
    ],
)
```

Both schemas are `"type": "object"`, each with its own `properties`, `required` list and `"additionalProperties": False`. Inputs follow those schemas when the stop reason is `tool_use`.